The log-email example of the crm-autopilot skill, in Anthropic's small-business plugin, writes an email activity to a HubSpot deal with three properties. `hs_email_subject` holds the thread subject, `hs_email_text` holds a short summary, and `hs_timestamp` holds the time of the latest message in the thread. The activity is associated with both the contact and the deal. The made-up sample values are:

```
hs_email_subject: Acme Q2 pricing follow-up
hs_email_text: "Sarah confirmed 50 seats at USD 360/seat (USD 18K). Signed SOW coming Friday."
hs_timestamp: yesterday, 4:12pm
Associated contact: Sarah Lin
Associated deal: Acme Q2 Expansion
```